Anthropic's Claude Haiku 4.5 model was introduced on October 15, 2025 as the company's fastest and most intelligent Haiku model up to that date, with near-frontier performance. The launch described three settings as ideal for Claude Haiku 4.5: real-time applications, high-volume processing, and cost-sensitive deployments that require strong reasoning.